`fetchVia` and `url` are two fields in the `<state>.json` state-policy configs of the fraud-detection skill in Anthropic's healthcare plugin. `fetchVia` is set to `"browser"` if curl gets a 403 and to `"curl"` otherwise. Each entry in the `docs` list has a `url`, which holds the actual PDF href when the crawl found it and is left `null` if reaching the PDF needs a deeper click.